With `ant messages create`, the `ant` CLI (the Claude API's command-line tool) sends a question to the Messages API and prints the JSON response in the terminal. It works after a CLI sign-in and also with an API key, though a developer who chose the key route must install the CLI before running it.

```bash
ant messages create \
  --model claude-opus-5-6 \
  --max-tokens 1000 \
  --message '{role: user, content: "What is grid-scale battery storage?"}'
```